# Three Security Principles for Hardening Claude Code and Agent SDK Deployments

Some deployments of Claude Code or the Agent SDK need more hardening than Claude Code's defaults provide. Three principles guide the options for those deployments.

**Security boundaries.** A security boundary is a line that separates components holding different levels of trust. In a high-security deployment, you can keep sensitive resources, such as credentials, outside the boundary that contains the agent. When something goes wrong in the agent's environment, whatever sits outside that boundary remains protected.

API keys illustrate the idea. The agent doesn't have to hold the key itself. A proxy running outside the agent's environment can add the key to outgoing requests, so API calls succeed while the credential stays invisible to the agent. Multi-tenant deployments and agents that process untrusted content are where this pattern is useful.

**Least privilege.** When needed, the agent can be limited to the capabilities its specific task requires. The restriction takes a different form for each kind of resource:

| Resource | How to restrict it |
| - | - |
| Filesystem | Mount only the directories the task needs, preferably read-only |
| Network | Use a proxy to limit traffic to specific endpoints |
| Credentials | Have a proxy inject them instead of exposing them directly |
| System capabilities | Drop Linux capabilities in containers |

**Defense in depth.** High-security environments gain protection from several controls layered together. The options include container isolation, network restrictions, filesystem controls, and request validation at a proxy. No single combination suits every deployment, because the right one depends on your threat model and your operational requirements.